**Q: I filter my Claude batch results down to the `succeeded` ones and parse them all as JSON. That should weed out schema failures, right?**

It won't. In batch results, a structured outputs request that stops with `schema_enforcement_failed` has the result type `succeeded`. That stop reason, which models later than Claude 5.5 can return, means that the response didn't match your schema. Its content can be empty, and its JSON can be cut short or absent.

Add a second filter after the result type. For each `succeeded` result, look at the response's `stop_reason`, and parse the JSON output only when the value is `end_turn`. Discard the responses that show `schema_enforcement_failed` and send those requests again from your own code.